**Q: I figured the view result from the code execution text editor was for text files only. Does the Claude Messages API say what kind of file was viewed?**

The view result covers more than text. A `text_editor_code_execution_view_result` object has a `file_type` field with three possible values: `text`, `image` or `pdf`. Alongside it is a `content` string. Three numeric fields, `num_lines`, `start_line` and `total_lines`, are optional and can be null.

```json
{
  "type": "text_editor_code_execution_view_result",
  "content": "first line",
  "file_type": "text",
  "num_lines": 1,
  "start_line": 1,
  "total_lines": 1
}
```

The object is one of the content types of the `text_editor_code_execution_tool_result` block.